# How to Move Your Work from the Claude Science Desktop App to Claude

These steps are for people who used the standalone Claude Science desktop app, which has closed, and now use Claude Science inside Claude. Compute connections need to be set up again by hand.

**1. Add your app work.** Go to claude.ai/move-claude-science, which adds your Claude Science app work to Claude and also answers questions about moving. If you are on a Team or Enterprise plan, an admin may need to allow this first.

**2. Look for your Specialists among your plugins.** The Specialists you made in the desktop app come over as plugins when you add your work through that page. The exception is an organization that has HIPAA compliance enabled, where they do not come over.

**3. Reconnect each SSH host.** Every server or cluster has to be connected again, in one of two ways:

- Remote control, which is the recommended method. Code runs in a sandbox by default.
- SSH from the Claude desktop app, using your existing key. Shell commands sent over SSH run without a sandbox.

**4. Set up Modal with its new plugin.** Modal connections from the old app don't come over. A new plugin for Modal is in the Claude Directory at claude.ai/directory/modal. Your Modal account, images, and data remain yours.

**5. Set up BioNeMo NIM with its new plugin.** BioNeMo NIM connections don't come over either. The Claude Directory has a new plugin for NVIDIA BioNeMo NIM.

Steps 3 through 5 apply only if you used those connections in the old app.